**New admin here. If I push a new Claude Desktop version while someone has the app open, how do they find out?**

The app tells them, provided your third-party (3P) deployment sets `disableAutoUpdates`, the key that stops automatic updates. When you install a version with your own tools and the install lands while Claude Desktop is open, the running app finds the newer version on the device and shows **Relaunch to update** in the sidebar. Clicking it moves the person to the newer version.

On Linux, the open app shows **Relaunch to update** after `apt` installs the newer version. On Windows, it appears for installs from the `.msix` package. On macOS, it's best to install while the app isn't running.